`ANTHROPIC_API_KEY` is required for chat in the retail example of Anthropic's anthropics/commerce-agents repository. The key can be placed in the `.env` file at the repository root or set in the environment. Two parts of the ACME demo work without it: browsing the catalog and using the merchant portal's widgets.